**Q: I ran `/init` in Claude Code and got a generated CLAUDE.md. How do I tidy it up, and how can I tell whether my edits have any effect?**

CLAUDE.md is the project memory file that Claude Code reads when a session starts, and a short exercise both trims and tests it:

1. Read what Claude wrote and delete any line you wouldn't bother telling a new teammate.
2. Add one correction you keep having to repeat, such as "Use server actions instead of API routes where possible".
3. Start a new session.
4. Ask for something that the correction covers, and check whether Claude followed it.

With the example rule, you'd request a feature that could be built either way and see whether Claude picks a server action.